Factory estimated, in Anthropic's case study on the company, that its Claude-powered Droids had saved approximately 550,000 hours of development time across all its customers. Droids are Factory's AI systems for automating software development tasks. The average saving per organization was about 2,300 hours, which translated to a 20% reduction in development cycle time.